Each reaffirmation of a hold produces a new numbered document, `legal-hold-v[N].docx`, where N is the next version number. The same run adds an entry to `history.md` and changes the `last_refresh` and `next_refresh` fields in `_log.yaml`, editing the `custodians` list only if it changed. The document states the current, possibly amended, scope and requests re-acknowledgment; its first line is "This is a reaffirmation of the legal hold originally issued [date]." These are the outputs of `/legal-hold --refresh` in the litigation-legal plugin of Anthropic's claude-for-legal repository.